**Q: `/status` in Claude Code doesn't say HIPAA anywhere, though I was told our org has it. What do I check first?**

With the HIPAA configuration on a Claude Enterprise organization, the **Status** tab should list `HIPAA` on the `Organization configuration` line. If it's missing, check three causes in this order:

1. **The wrong account or connection.** `/status` should show your organization on the `Organization` line, and it should show no `API provider` line (cloud provider or Claude apps gateway) and no `Anthropic base URL` line (`ANTHROPIC_BASE_URL` is set).
2. **A blocked policy fetch.** Look for an `Organization policy` line in `/status`, which gives the cause. Allow `api.anthropic.com` through your proxy, then restart Claude Code.
3. **The configuration isn't applied yet.** Ask your organization's Primary Owner whether they have applied it.